**Progress notes that keep vanishing**

Hana told a long-running Claude Code background session to record messages like "step 3 of 7" by editing `~/.claude/jobs/<id>/state.json`. The notes appear briefly and then disappear.

That directory is not a stable interface. Values that a session or another program writes to `state`, `detail`, `tempo` or `needs` are replaced on the next update, so her notes get overwritten.

For progress in the session's own words, Hana should have it write a file of its own, for example under `$CLAUDE_JOB_DIR/tmp`. Each background session has `CLAUDE_JOB_DIR` set to its `~/.claude/jobs/<id>` directory, so a shell command in the session can do this:

```bash
echo "step 3 of 7: migrating tests" >> "$CLAUDE_JOB_DIR/tmp/progress.txt"
```

That scratch directory is removed when the session is deleted. To read the session's state, she uses `claude agents --json`, part of agent view (research preview).